**A stop button that leaves no trace**

In an invoice-processing product, an operator presses "cancel" on a job that has already halted at its spending limit. The request succeeds, yet the job's state is unchanged and the history shows no record of the click. The developer suspects a lost request.

This is expected in Claude Managed Agents. The button sends a `user.interrupt` event. While a session is paused at its budget, meaning all threads are paused at the cap, that event is accepted and ignored. It is never persisted, does not appear in the event list and changes nothing.

The developer should not wait for the interrupt to show up in the history, and can disable the button while the session-level `stop_reason` is `budget_reached`. Continuing the work requires raising or removing the session's budget.